**`publish_policy` on `org_library_submission_created`: current org setting or something else?**

It is a snapshot, so it doesn't necessarily match today's setting. This activity from the Compliance API feed (`GET /v1/compliance/activities`) records a member submitting a skill or plugin to the organization library, and its `publish_policy` holds the organization's Publishing setting at the moment the submission was made. The value "review" corresponds to the setting Requires review, and "open" corresponds to Open. The enum has two more members, "off" and "unspecified", so code that switches on the field should accept all four values. To learn whether a reviewer actually decided on the submission, read the matching `org_library_submission_resolved` activity.